It is Amira's first week at a retail analytics company. A colleague gave her an Azure resource name and a key for the Claude models hosted there, and she is searching for a special launch command that points her terminal assistant at Azure.

Claude Code on Microsoft Foundry starts with the ordinary command, and the environment carries the configuration. Amira sets the variables, then runs `claude` from her project directory:

```bash
export CLAUDE_CODE_USE_FOUNDRY=1
export ANTHROPIC_FOUNDRY_RESOURCE=my-resource
export ANTHROPIC_FOUNDRY_API_KEY=your-azure-api-key
claude
```

She replaces `my-resource` with the resource name alone, not a URL, and uses her real key. Her model variables, such as `ANTHROPIC_DEFAULT_OPUS_MODEL`, should also be pinned to deployment names. Claude Code reads `CLAUDE_CODE_USE_FOUNDRY` and the other Microsoft Foundry variables from the environment, and it connects to the Azure resource on the first prompt.